**Letting the Claude API move the cache breakpoint**

A conversation gets longer with each request, so the best place to end its cached prefix keeps shifting. The Claude API can track that position itself: it marks the last cacheable block and advances the mark as new turns arrive. A developer asks for this by putting `cache_control` on the request as a whole, beside `system` and `messages`, with no marker needed on any content block. The feature is called automatic caching, and it works on the models and platforms that support it.

```json
{
  "system": "<large shared prompt>",
  "messages": [{"role": "user", "content": "Next question"}],
  "cache_control": {"type": "ephemeral"}
}
```